A "not tried" entry in the options table of a measured latency-optimization search, which weighs many changes to a Claude API workload on an eval, marks a lever (candidate change) that the search looked at and did not run. The status always comes with a reason, drawn from these eight:

- doesn't apply here
- not available
- already in the baseline
- not asked for
- small expected gain
- above your cost limit
- out of budget
- needs an eval

The baseline is the workload's current setup.